# Briefing: browser use and computer use classes in Anthropic's SDKs (October 7, 2026)

**What was announced.** The Claude changelog entry dated October 7, 2026 reports that Anthropic's Python and TypeScript SDKs now run the tool loop for browser use and computer use. The entry is labeled Beta, and its account type is API.

**What was added.** Each of the two SDKs contains one class for the browser use tool and another class for the computer use tool. Both classes are in beta. They are meant for developers who build on either of those tools.

**What the SDK takes over.** According to the changelog, three jobs move into the SDK when a developer uses these classes:

- It runs the tool loop, the repeated cycle in which tool calls are carried out.
- It applies the URL policies and file policies that the developer has set for the browser.
- It calls the developer's approval callback, a function that the developer supplies and the SDK invokes.

**What stays with the developer.** Anthropic's summary is that "You write only the part that's specific to your setup." The policies and the callback still come from the developer, and the SDK is responsible for applying the policies and calling the callback.

**Status.** As of the October 7, 2026 announcement the feature is a beta, offered in the Python SDK and the TypeScript SDK.